Whether session creation succeeded or failed is the question answered by the record that comes back when a deployment is run through the Claude API's beta Run Deployment Now endpoint. How the session's lifecycle unfolds afterwards is outside what this record tracks. A developer who wants to follow a session over time will not find that information in the returned `BetaManagedAgentsDeploymentRun` object.